**Q: If our Claude support agent cites the documents we give it, is accuracy covered, or is there a second check worth adding?**

Add more than citations. Two separate guardrails address accuracy in a Claude customer support chatbot.

The first reduces hallucination, meaning statements the model makes without real support. Implement fact-checking mechanisms together with citations, so that responses are grounded in the information you provided. Anthropic's [citations cookbook page](https://platform.claude.com/cookbook/misc-using-citations) covers the citation part.

The second is cross-checking information: verify that the agent's responses align with your company's policies and with known facts. For an insurance bot, that could mean comparing its description of a coverage option with what the company's policy says about that option.